**If I edit the claude-quickstarts webhook-demo agent and run `ant apply .` a second time, I'll end up with a duplicate agent, won't I?**

You won't. Editing the agent's file and applying again is the documented way to change it. In `managed-agents/self-hosted-sandboxes/webhook-demo/` of anthropics/claude-quickstarts, edit `agents/webhook-demo.md` and then run:

```sh
ant apply .
```

This publishes a new version of the same agent. The reason is `claude-lock.json`, the lockfile that `ant apply` wrote when it first created the resources. It remembers which resources the files became, so the `ant` CLI connects the edited file to the agent that already exists.